**Declaring capabilities before authorizing in a Zoom App**

Three capabilities and a version string are declared before anything else happens in the frontend of the Zoom plugin's In-Client OAuth example, part of the `zoom-apps-sdk` skill in Anthropic's `knowledge-work-plugins` GitHub repository. The capabilities are `authorize`, `onAuthorized` and `getUserContext`, and the version is `'0.16'`. The function that receives them is `zoomSdk.config`, on the object imported from the `@zoom/appssdk` package.

```javascript
import zoomSdk from '@zoom/appssdk';

await zoomSdk.config({
  capabilities: ['authorize', 'onAuthorized', 'getUserContext'],
  version: '0.16'
});
```